Claude's token counting endpoint (`messages/count_tokens`) returns an `input_tokens` estimate before a message is sent, and that number has two practical uses. It helps keep a prompt within the chosen model's context window. It also helps you stay within the rate limits of your usage tier, because you can check a request's size ahead of sending it. The actual input token count may differ from the estimate by a small amount.